**Q: At the most advanced stage of AI adoption that Anthropic describes for investment firms, are people out of the loop entirely?**

They are not. The top of the AI maturity curve in Anthropic's guide "The AI Investment Firm" is called "Core business processes". Claude runs the process at this level, but a person still reviews the exceptions and approves the results before they are acted on. The guide describes the end state as Claude running a process end to end, with a person checking the exceptions and a sample of the rest. One level down, at "Department KPIs", the arrangement is described as Claude doing the work while a person checks it.